To reach SharePoint and Teams along with OneDrive and Outlook, Claude needs a Microsoft account that was issued by the user's employer or school and that belongs to a Microsoft Entra tenant. Claude's Microsoft 365 connector calls this a "work or school account." If it isn't clear whether a given account counts as one, the organization's IT administrator is the person to ask.